Asked to write up the result of a debate in the Model Context Protocol (MCP) project, Noor drafts one line: "We chose the second approach." A contributor reading it next year would not know who agreed or why.

An MCP decision record needs five things: who decided, the context, the options considered, the rationale, and the next steps. Noor expands her draft to cover each one and puts it in a GitHub Discussion with the `notes` label. If the decision concerns a Specification Enhancement Proposal (SEP), it can go on that SEP's pull request instead.

Some decisions are recorded in a second place as well. A change to the MCP specification also goes in the changelog, and a change to the project's process is recorded in the MCP community pages.